Suppose ten sessions share an environment on a self-hosted Claude Managed Agents server, each in its own production container. A container holding a credential valid across the whole environment would have access to all ten, though it needs only its own. The narrow credential is the work item's secret, which works for one session alone, and it is what each container should be handed. The broad credential is the environment key, `ANTHROPIC_ENVIRONMENT_KEY`, and it must stay outside session containers.